**Conversation: A Support Director and an Engineer Set Goals for Claude Routing**

**Director:** We are replacing our keyword rules with Claude. Can I keep the reports I already have?

**Engineer:** Probably many of them. Ten common criteria can be useful with or without an LLM. They are routing accuracy, time-to-assignment, rerouting rate, escalation rate, first-contact resolution rate, average handling time, customer satisfaction scores, agent productivity, self-service deflection rate and cost per ticket.

**Director:** Finance cares about the last one.

**Engineer:** That is the average cost to resolve each ticket. Efficient routing should help bring it down over time. Benchmarks vary widely, but many organizations aim for 10–15 percent less after moving to an improved routing system.

**Director:** What should I expect from the agents?

**Engineer:** Count tickets resolved per agent per day, or per hour. The goal for agent productivity is a 10–20 percent improvement once the new system is in place.

**Director:** Our categories change often. How do we know the router keeps up?

**Engineer:** That is adaptation speed, one of the LLM-specific criteria. We introduce new ticket types and measure how long Claude takes to reach satisfactory accuracy on them, say more than 90 percent. We aim for that within 50–100 sample tickets.

**Director:** My team leads will also want to know why a ticket went where it did.

**Engineer:** Then we track an explainability score. People rate the quality and relevance of Claude's explanations for its routing decisions on a scale such as 1–5, and we want the average to be 4 or higher.